An analytics company runs its chat agent on Claude Sonnet 5.5 in several environments and wants to resume stored conversations in any of them. Will the earlier reasoning still count? With preserved thinking, the thinking blocks from some models, Sonnet 5.5 included, work only in the account that produced them or a linked one. In any other account, the API drops them unbilled, and the request still goes through.

The meaning of "account" depends on where you call Claude:

- It is your organization on the Claude API, Claude Platform on AWS, Claude Models on Google Cloud (Anthropic managed), and Microsoft Foundry.
- It is your AWS account on Amazon Bedrock.
- It is your Google Cloud project on Claude Models on Google Cloud (Google managed).

To retain the reasoning, resume in the producing account or a linked one, and send the full history.